**A colleague told me ZoomInfo's connector for Claude has no tool for news, just contact and company lookups. Is that true?**

Your colleague is mistaken. The tool list for the ZoomInfo connector in the Claude marketplace includes `search_news`, and next to it are `search_scoops` and `search_intent_signals`. ZoomInfo's listing uses the word "scoops" in the phrase "executive-change scoops," and it presents those scoops and buying intent signals as ways to know which accounts are in market right now. The list closes with two further tools, `lookup` and `submit_feedback`. All five are among the connector's 21 tools, in addition to `search_contacts` and `search_companies`.